**Design note: an internal inventory of Claude Tag Bundles**

This note describes a tool that reports how Bundles are configured. It uses the Claude Tag API, a beta limited to Claude Enterprise organizations, with the beta header `experimental-claude-tag-2026-10-21`.

**Descriptive data.** The Bundle object (`beta_claude_tag_bundle`, on `beta/organization/claude_tag/bundles`) supplies the name, description, and instructions. The access a Bundle grants isn't held in that object, so the inventory can't derive it from there.

**Instructions.** The tool reads these from the Bundle. Slack channel and workspace settings never display a Bundle's instructions, not even in a read of what applies in a channel. The report labels the value "current instructions," because Claude Tag sessions that are already running keep whichever instructions they began with.

**Repository columns.** Each Bundle gets two columns, one per list. Field names depend on the SDK language:

| List | Field | C# and Go | Java and PHP |
| --- | --- | --- | --- |
| Write access | `repositories` | `Repositories` | `repositories` |
| Read-only | `read_only_repositories` | `ReadOnlyRepositories` | `readOnlyRepositories` |

**Connection checklist.** For administrators planning new entries, the report explains what a connected GitHub organization is. On github.com, the organization needs Claude's GitHub App installed and a connection in claude.ai. On a GitHub Enterprise host that's set up in claude.ai, it needs that host's GitHub App installed. Neither personal accounts nor suspended installations qualify. The report also notes that, on both kinds of host, the App's reach is the set of repositories its installation covers.